# Escalation triage with Claude Tag

A support team's escalations channel collects problems of very different weight, and someone usually has to keep reading it so that the urgent one is not missed. Claude Tag, which a team brings into a channel by adding @Claude, can take over that watch. It assesses and routes each message on arrival and @-mentions a person only for a P1, the urgent severity level. The team then spends less of its time scanning the channel.

The arrangement needs the team's ticketing tool connected and proactive replies turned on for the channel. It starts with one instruction, posted once in the escalations channel, that makes triage a standing responsibility for Claude. After that message, every new escalation receives a severity and an owner from Claude, written in the escalation's own thread. This happens whether or not anyone tags Claude.

Triage involves three further pieces of work on each escalation:

- **Matching.** Claude compares the escalation with earlier tickets.
- **Routing.** Claude tags the team that owns the problem.
- **Drafting.** Claude writes a first response for a support agent to send.

The draft is as far as Claude goes toward the customer. Claude Tag can write the reply but does not send it. The text stays in the escalation's thread until an agent has reviewed it and sent it from the team's support tool.

Claude's assessments are open to change. Any member of the channel can correct a severity, correct an owner, or change the conditions under which Claude alerts a person.